**`SDKControlMcpReadResourceResponse`**

`SDKControlMcpReadResourceResponse` is returned by `readMcpResource()` in the TypeScript Agent SDK and carries an MCP server's `resources/read` result:

```typescript
type SDKControlMcpReadResourceResponse = {
  contents: {
    uri: string;
    mimeType?: string;
    text?: string;
    blob?: string;
    _meta?: Record<string, unknown>;
  }[];
};
```

Treat the contents as untrusted third-party HTML and render them in a sandbox. The type requires TypeScript Agent SDK v0.3.280 or later, and the call is available when `capabilities` on the init message includes `mcp_read_resource_v1`.